**Exercises: reading Claude Tag rule and credential events**

These problems use Activity Feed events for Claude Tag Bundles. The Claude Tag API is in beta and available only to Claude Enterprise organizations. A proxy rule is a domain entry or the hosts and paths that get a Bundle credential. The letters stand in for real IDs.

**1.** A `ccr_agent_proxy_rule_deleted` event has `rule_id` R and names no credential. How do you tell what it concerned?

*Answer.* Find the `ccr_agent_proxy_rule_created` event whose `rule_id` is also R, provided the feed recorded it. A value in its `injected_credential_id` is the credential. If the field is unset, R was a domain entry.

**2.** That lookup yields credential A. A later `ccr_agent_proxy_credential_rotated` event has A in `previous_credential_id` and B in `credential_id`. What is the credential's new `id`?

*Answer.* B. The rotation event reports a secret replaced outside the API, and its `credential_id` is the `id` after the change.

**3.** A parser requires `profile_id` on that rotation event. Is this safe?

*Answer.* No. `ccr_agent_proxy_` events hold the Bundle's `id` in `profile_id`, but some replaced secrets are the exception.

**4.** A request to add a domain entry returns `503`, yet `ccr_agent_proxy_rule_created` appears. Was the entry stored?

*Answer.* The event doesn't settle it. After a `503`, credential and domain entry requests can record events with nothing stored, so read the Bundle's domain entries. For the same status, a plugin request might record no event, and a repository request can record one whose list of repository changes is empty. Check the plugin list or repository lists in those cases.